`ANTHROPIC_WORK_SECRET`, the work-item secret in Claude Managed Agents self-hosted sandboxes, has a strict handling rule. Pass it only into the sandbox that serves the session it was issued for. Never put it in container images, on shared volumes, or in logs. The secret is issued by Anthropic per session, and it can post that session's events and read and write the memory stores attached to the session.